Administrators who want a sample token for their own testing can't get one from Claude Tag's federated agent access, which offers no such request. End-to-end testing goes through each connection type's Verify step instead. For a gateway, a single mechanism makes Anthropic deliver a token ahead of Claude's first call, and that mechanism is the console's connection check.